**How to log every request with middleware in the Anthropic Python SDK**

Middleware is a hook in the Anthropic SDK that runs your code around the HTTP client's work. These steps add a middleware that prints each outgoing request and the status code that comes back.

1. Import `Anthropic`, `APIRequest`, `APIResponse` and `CallNext` from `anthropic`.
2. Write a function that takes the outgoing request and the next handler. The next handler is the following middleware in the chain. When your function is the last middleware, the next handler sends the request with the HTTP client.
3. Put outbound logic above `call_next(request)` and inbound logic below it. That call forwards the request.
4. Return the response from that call, or a replacement for it.
5. Pass the function to the client in the `middleware` list.

```python
from typing import Any

from anthropic import Anthropic, APIRequest, APIResponse, CallNext


def logging_middleware(request: APIRequest, call_next: CallNext) -> APIResponse[Any]:
    print(f"-> {request.method} {request.url}")
    response = call_next(request)
    print(f"<- {response.status_code}")
    return response


client = Anthropic(middleware=[logging_middleware])
```

The first `print` reads `request.method` and `request.url` on the way out. The second reads `response.status_code` on the way back.

This synchronous function suits the `Anthropic` client. `AsyncAnthropic` takes only async middleware, so an async application needs a different version: declare it with `async def`, write `await call_next(request)`, and annotate it with `AsyncCallNext` and `AsyncAPIResponse`.